Reporters of a Claude Code Action bug are invited to paste their Claude workflow.yml file in full, provided that it is not sensitive. Claude Code Action, a Claude Code action for GitHub pull requests and issues, decides when to activate from the workflow context. The invitation, phrased as something to "consider", sits under the heading "Workflow yml file" in the "Bug report" issue template of anthropics/claude-code-action.